**Code review: a cleanup job for Claude Managed Agents**

The job under review calls the beta Managed Agents HTTP API (`anthropic-beta: managed-agents-2026-04-01`) each night to tidy test resources. An agent here is a saved configuration, and a session is created from one. The job's request plan reads:

```
GET    /v1/sessions
DELETE /v1/sessions/{session_id}
GET    /v1/agents
DELETE /v1/agents/{agent_id}
```

**Line 1.** ListSessions is paginated, so the job has to follow the pages or it will miss sessions.

**Line 2.** DeleteSession is valid. Sessions also have ArchiveSession at `POST /v1/sessions/{session_id}/archive`, so the job may use either. The remaining session routes, `POST /v1/sessions` to create, `GET /v1/sessions/{session_id}` to read and `POST /v1/sessions/{session_id}` to update, aren't needed here.

**Line 3.** ListAgents is correct.

**Line 4.** This endpoint doesn't exist. The agent API has list, create (`POST /v1/agents`), get and update (`GET` and `POST` on `/v1/agents/{agent_id}`), version listing (`GET /v1/agents/{agent_id}/versions`) and archive, with no delete. The replacement is:

```
POST /v1/agents/{agent_id}/archive
```

**Before merging that fix,** narrow the selection. The pull request description says a wrongly cleaned agent can be restored the next morning, which is untrue. ArchiveAgent is final and has no unarchive counterpart. The agent turns read-only, and although its existing sessions carry on, new sessions can no longer reference it. Because every session needs a pre-created agent, a service that depended on the archived one would need another agent before it could start sessions again.